**Q: My understanding is that Anthropic's dd-checklist skill just produces a list of diligence items and stops there. Is that right?**

No, generating the lists is only the second of five steps. The `dd-checklist` skill, part of the private-equity plugin in anthropics/financial-services, lays out this workflow:

1. Scope the diligence by asking the user about the target and the deal.
2. Generate checklists for each workstream.
3. Track the status of every item.
4. Maintain a red flag summary as a running list.
5. Produce the output, which by default is an Excel workbook.

Scoping comes before any checklist is written, and three steps follow the checklists: status tracking, the red flag summary and the output.